**When old logs fill every request to Claude**

An AI agent that investigates failed payments may have Claude read log files one after another. Once Claude has judged a log and moved to the next, the earlier text is of no further use, yet it is resent in full with each new request. By the 20th log, 19 unneeded logs ride along every time. Long tasks that pile up stale tool results in this way call for a feature that clears the old ones out, and that feature is context editing, available in beta.